An IT architect at a publishing firm is drawing a diagram of network traffic for her developers' coding tools. She needs one arrow for prompts and code, and she isn't sure whether it should point at Anthropic or at the company's own gateway.

Her company manages Claude Code in the terminal from the Enterprise Admin Console, where the **Connection** page names the inference provider or gateway. While a terminal uses that connection, model requests and their content go from the developer's terminal to the organization's provider or gateway. If the admin set a base URL for the provider, they go to that base URL.

Her diagram needs a second set of arrows as well. The terminal exchanges data with Anthropic for the sign-in and the settings: settings downloads use `api.anthropic.com`, and completing, renewing, or ending the sign-in uses `platform.claude.com`.